Looking up a vault, listing uploaded files or inspecting a skill is occasional work. It happens at deploy time or when someone wants to check something, and it runs from a terminal or a CI job rather than inside a product's request loop. Calls of this cadence, such as `list`, `retrieve`, `archive` and anything run with `--debug`, suit the Anthropic CLI, `ant`. Together with agents and environments, skills, vaults and files make up the Claude API's control plane.